Opening a colleague's workbook, a senior reviewer cannot tell which numbers were typed in by hand, which are calculated, and which come from another sheet. The initiating-coverage skill in the equity-research plugin of Anthropic's anthropics/financial-services repository addresses this in its quality checklist for initiation reports, the reports that begin coverage of a company. For the Excel financial model, it sets three text colors:

- Blue text for hardcoded inputs
- Black text for formulas
- Green text for links to other sheets

With that convention, the color of a cell shows the reviewer where its value comes from. The same formatting checks also ask for professional formatting with borders and shading, and for clear section headers and labels.